**A tenant-specific URL and what it means for issuer setup**

Microsoft Entra serves an OIDC discovery document at a URL that contains the tenant ID, which for v2.0 tokens is `https://login.microsoftonline.com/<TENANT_ID>/v2.0`. Two things follow for Anthropic's Workload Identity Federation. One record cannot stand in for several tenants, so each tenant is registered on its own, and the record's `jwks` field uses discovery mode. The record is called a federation issuer, and for AKS (Azure Kubernetes Service) it takes this shape:

```json
{
  "name": "azure-prod-tenant",
  "issuer_url": "https://login.microsoftonline.com/<TENANT_ID>/v2.0",
  "jwks": { "type": "discovery" },
  "max_jwt_lifetime_seconds": 7500
}
```